In the Claude marketplace, the developer tier Verified marks plugins that come from developers whose identity Anthropic has verified. One plugin holding that tier is filed under Marketing, APIs and Finances and links Claude to a user's own Google Ads, Meta, LinkedIn and other ad accounts. Both the plugin and its maker are named PaidSync.